**Cancelling a response without leaving the session**

To interrupt Claude mid-response, or to cancel a shell command you started with the `!` prefix, while staying inside an attached Claude Code background session, use the usual interrupt key, `Ctrl+C`. You remain attached afterward. The same key only takes you out when the prompt is empty and you press it two times. This applies to background sessions such as those managed in agent view, the research-preview screen that `claude agents` opens.